**Q: How do I downgrade a service account from admin using the Claude API, and what roles are there to pick from?**

Use the optional `organization_role` body parameter of the Update Service Account endpoint, `POST /v1/organizations/service_accounts/{service_account_id}`. It replaces the account's org-level role and accepts two role values, `"admin"` and `"developer"`. To downgrade, send:

```json
{ "organization_role": "developer" }
```

Omitting the parameter or sending `null` leaves the role unchanged, so `null` will not strip admin from an account. Going the other way has an extra condition: setting the role to `admin`, even when it is already `admin`, may need an interactive credential (a user OAuth token or a Console session). Every call requires an OAuth access token with the `org:admin` scope rather than an Admin API key.